"Quick Probes" is step 6 of the Meeting SDK macOS 5-Minute Preflight Runbook in the partner-built Zoom plugin (anthropics/knowledge-work-plugins). It lists three tests for a Zoom Meeting SDK macOS integration. First, init/auth succeeds before a join/start attempt. Second, the join/start flow completes once on the target platform without stale state. Third, the core media controls, which are audio, video and share, respond to expected events.